**Q: Can the Claude Enterprise cost report split token spend into cache writes, cache reads, input and output?**

Yes, through the `token_type` field of `GET /v1/organizations/analytics/cost_report`. It is set only when `group_by[]=token_type` is used and the row's cost is `cost_type=tokens`; in every other case it is null. It has five values: `cache_creation.ephemeral_1h_input_tokens`, `cache_creation.ephemeral_5m_input_tokens`, `cache_read_input_tokens`, `output_tokens` and `uncached_input_tokens`. Note that cache creation is divided between two values, `ephemeral_1h` and `ephemeral_5m`, so a script that totals cache writes has to add both.

Access requires a Claude Enterprise plan and an API key with the `read:analytics` scope. The endpoint is legacy, and new integrations should use `GET /v1/organizations/analytics/cost`.